Four developers at a small agency share a repository and a review helper in Claude Code. Each has been keeping private notes on what the helper should remember, and they want one set that travels with the code.

A custom subagent's `memory` field creates a persistent directory, and its value chooses the scope:

- `user` uses a folder named after the subagent in `~/.claude/agent-memory/`, for learnings that apply across all projects.
- `project` uses `.claude/agent-memory/<name-of-agent>/`, for project-specific knowledge that is shareable via version control.
- `local` uses `.claude/agent-memory-local/<name-of-agent>/`, for project-specific knowledge that shouldn't be checked into version control.

The agency wants `project`, which is also the recommended default:

```yaml
---
name: code-reviewer
description: Reviews code for quality and best practices
memory: project
---
```

The field has no effect if auto memory is turned off.